**Q: How do I notice when a child thread gets created in a Managed Agents session on Bedrock?**

Watch for the `session.thread_created` event. The beta Claude Managed Agents API on Amazon Bedrock emits it whenever a child thread is created, and it is written to the output stream of the parent thread. That placement lets a client observing the session see each new child appear. To look up these events afterward, pass the type to the List Events endpoint's `types[]` filter:

```
GET /anthropic/v1/sessions/{session_id}/events?types[]=session.thread_created
```